**Briefing: permission verdicts and deny rules under Claude Code's sec-default mod**

sec-default is the security default for organizations that ships inside Claude Code. This briefing covers how it treats `tool.check`, the event where a tool call receives its permission verdict, and how that relates to `tool.list`, the event that builds the tool pool. The user tier is where a person's installed plugins run.

**Tightening only.** At `tool.check` a person's plugin can only tighten a verdict. The one exception is the plain prompt where no permission policy is set. A deny and every other ask, whoever answers it, hold whole over the user tier.

**The re-run.** A rewrite counts as not tightening when it gives a more permissive decision, or the same decision under another reason or with what it names changed. In that case the dispatch runs again past the user tier, and the resulting verdict is the answer as the engine gave it, unless the chain's answer is stricter.

**Organization hooks and skills.** The call of a settings `mcp_tool` hook that is or may be the organization's, read from `next.origin.hookOwner`, goes past the user tier. It does so in the `.catch` as well, because a refused hook is skipped. A skill that the organization has a person approve cannot be loaded by a person's plugin acting by itself.

**Deny rules in the pool.** At `tool.list`, a managed `permissions.deny` rule that is a whole tool or names a server removes it from the answer, together with a hook-added name that reads as it, in every case but `allowModsToOverrideDenyRules`.

**Boundary.** The `tool.list` hook works from names and reads no schema, and its guard reaches the listing only. On a tool the organization added, a person's `tool.call` hook still runs above the organization's.